A `server_tool_use` block in a Claude API response records a call to a server tool, one that Anthropic runs. The block can arrive with no result block yet. That happens when Claude calls the server tool and a client tool (one the application runs) in the same group of parallel tool calls. The API then hands control back before the server tool runs, and the response has `stop_reason: "tool_use"`. Once the application returns the client tool results, the API runs the server tool.